**`deleted_at` is not a universal deletion marker for projects**

In the Claude Enterprise Compliance API, `deleted_at` is populated on a classic project (one that bundles chats) after a user deletes it, and that project continues to be listed. Nothing similar remains visible for a project in the new projects experience. Once a user deletes one of those, the API stops returning both the project and its files, and the project's sessions are deleted along with it.